Three tools appear on a Claude marketplace listing for planning flights and hotel stays inside Claude: `search_hotels`, `search_flights` and `get_hotel_pdp_offers`. The first two names begin with `search_`, while the third begins with `get_`. All three belong to the Expedia plugin for Claude, which offers real-time prices and availability and currently serves travelers in the US.